**So IT changed something in Entra last week, and now Claude says "Failed to call tool" whenever it goes after certain Microsoft 365 stuff. Is there anything I can do on my end?**

That message is what Claude's Microsoft 365 connector returns when it tries to reach a resource using a Microsoft Graph permission that an Entra admin has revoked, so IT's change is a likely cause.

As a member, you can stop the failed attempts. Open your own Microsoft 365 settings in Claude and turn off the specific tools that rely on the revoked permission, which prevents Claude from trying them. Doing so doesn't bring the access back. Restoring the permission means granting admin consent again in Microsoft Entra, so ask IT if you need that data.